**Q: I enabled prompt caching, made one test call, and it wasn't any cheaper. Is caching broken?**

One call can't show the saving. Prompt caching on the Claude API reduces the price of context that you send repeatedly, and the first request carries no discount. Subsequent requests pay much less, and only for the cached portion.

To see the effect, send more requests that reuse the same context, for example the same long document in `system` with a top-level `cache_control={"type": "ephemeral"}` passed to `client.messages.create(...)` in the Python SDK.

When you budget, don't apply one fixed percentage across all models. The price of a cache read, meaning tokens served from the cache, differs by model, so use the rate for the model that you actually call.